Developers who want guidance on the architecture of a Claude Code plugin, the layout of its directories and the best practices for organizing it can find that material in the anthropics/claude-plugins-official repository on GitHub. There, the Plugin Development Toolkit, known as plugin-dev, divides its help across seven skills, and the one devoted to architecture and layout is called plugin-structure.